**I'd have guessed OffDeal's AI struggled with M&A work because the models weren't smart enough. Wasn't that the main issue?**

No. According to Anthropic's case study, the deepest constraint for the investment bank OffDeal before it adopted the Claude Agent SDK was context, meaning the information a model has in front of it while working. A single deal can involve more than a hundred million tokens of relevant information, including buyer profiles, past transactions, financial documents and market data. CEO and founder Ori Eldarov located the problem there rather than in model capability: "The gap was coming not from the model intelligence, but from context, lack of context."